A user who needs a coworker's contact details can look them up from Claude Desktop on third-party (3P), where model inference runs through an organization-configured provider. The organization's admin decides, through the connector's scope setting, whether this is available. This lookup, added in the Dec 10, 2026 update, happens in people search, part of the built-in Microsoft 365 connector.